A strict anti-Markdown prompt, meaning a detailed set of rules against lists, bold text and italics, does not suit every Claude model equally and can suppress structure that the content needs. Two models call for changes. Claude Fable 5.1 already formats sparingly, so remove the prompt or substitute a shorter formatting rule. Claude Sonnet 5.6 follows formatting instructions very closely, so take out the rules against lists whenever lists are wanted.